**Process Street form field, approval and user tools**

The Process Street integration for Claude includes four form field tools and two more for approvals and users:

```
listFormFields
listFormFieldOptions
listFormFieldValues
listFormFieldValuesByTask
listApprovals
listUsers
```

Every one of these six names begins with `list`. The form field group names fields, their options, their values and values by task. All are shown in the tools list on the Process Street page of the Claude marketplace.